One handler in a Go program can cover both the calls and the results of Claude's server-executed code. It needs a branch for the call (`anthropic.ServerToolUseBlock`) and a branch for each result shape. The usual shape from `CodeExecutionTool20260521Param` is `anthropic.BashCodeExecutionToolResultBlock`, but `anthropic.CodeExecutionToolResultBlock` can come back instead when another tool in the request lists code execution in its `AllowedCallers`. The Anthropic Go SDK separates these with the type switch `block.AsAny().(type)`, applied to every block in `response.Content`.

```go
var calls, results int
for _, block := range response.Content {
    switch block.AsAny().(type) {
    case anthropic.ServerToolUseBlock:
        calls++
    case anthropic.BashCodeExecutionToolResultBlock:
        results++
    case anthropic.CodeExecutionToolResultBlock:
        results++
    }
}
```